**Retrospective (hypothetical): four changes to a Claude agent that builds a dashboard**

Picture a team whose agent, running on one of Claude's latest models, needs many context windows to build a web dashboard. After a first attempt, the team records four changes for the second.

**One prompt becomes two.** The first attempt sent identical instructions to every window. The very first window now gets its own prompt for setting up a framework, meaning tests and setup scripts. Every window after it gets a prompt for iterating on a todo-list.

**Compaction is no longer assumed.** The team had compacted context each time a window filled. It will now try a brand new context window, since Claude's latest models are extremely effective at discovering state from the local filesystem, and in some cases that is worth preferring over compaction. A fresh start calls for prescriptive instructions about how Claude begins, so the later-window prompt spells out the opening steps.

**Test status gets a fixed shape.** For Claude to find state on disk, the state has to be written there. The team adopts a `tests.json` file in which each test has an `id`, a `name`, and a `status`, with summary counts alongside:

```json
{
  "tests": [
    { "id": 3, "name": "api_endpoints", "status": "not_started" }
  ],
  "total": 200,
  "passing": 150,
  "failing": 25,
  "not_started": 25
}
```

Only one of the test entries is shown here.

**The agent can check its own UI.** An engineer had been reviewing each screen by hand. Longer autonomous tasks require Claude to verify correctness without continuous human feedback, so the team will supply a verification tool. Its candidates are the computer use tool, the browser use tool, and a browser automation MCP server.